A solutions architect is writing a long notebook about a system with several moving parts. She has a diagram hosted on another site and wonders whether to link to it, and whether a big-picture view belongs in the notebook at all. The cookbook-audit style guide in the anthropics/claude-cookbooks repository leaves room for it. In a notebook's core sections, where features and concepts are taught, an author may include an architecture overview, show an entire project, or build toward a larger one. These are options, not requirements. The guide also invites visuals to help break up long content, and it states a preference on how to include them: "Prefer inline images over linking to external content." She adds an architecture overview and places her diagram inline in the notebook instead of linking to it.